# EFS by platform: a quick reference

The route to Enterprise Frontier Safeguards (EFS) depends on where an organization runs Claude. EFS, in beta, is Zero Data Retention (ZDR) for eligible organizations, with Sealed Safety Data (encrypted prompts, responses, and model reasoning) written to a customer-owned bucket.

| Platform | Access comes through | With a Business Associate Agreement (BAA) |
|---|---|---|
| Claude Platform | The Programs page in the Claude Console | The BAA doesn't change the rule on protected health information (PHI) |
| Claude Models on Google Cloud (Google managed) | The Anthropic account team | EFS is not currently available |
| Amazon Bedrock | AWS | EFS is not currently available |

**Claude Platform.** Accepting the terms grants EFS only to organizations that don't process PHI. An organization that wants EFS for its own use looks for **Enterprise Frontier Safeguards** at platform.claude.com/settings/programs and applies if the entry is missing. After Anthropic confirms eligibility, an Organization Admin accepts the terms on that page, and setup follows the EFS setup guide for the platform.

**Amazon Bedrock.** Claude Opus 5.6 is a special case here. EFS might not write this model's data to the customer's bucket, and eligible customers can qualify for ZDR on Claude Opus 5.6 without having a bucket.

**Claude Models on Google Cloud (Google managed).** The same two points about Claude Opus 5.6 hold: its data might not be written to the bucket, and eligible customers can qualify for ZDR on it with no bucket. A customer that has a bucket should still ask its Anthropic account team to confirm ZDR for Claude Opus 5.6 before relying on it.